**Q: Checking my understanding: in the Zoom Video SDK for Linux, incoming chat reaches me through a callback that I implement, and custom commands work the same way?**

Yes on both counts. The Zoom plugin's video-sdk skill says to implement `onChatNewMessageNotify()` in your delegate to receive chat messages, and `onCommandReceived()` to receive commands. A delegate is the object whose methods the SDK calls when an event occurs. Commands are custom messages passed between participants over the command channel. The sending side lives elsewhere: chat goes out through the chat helper, as in `chat->sendChatToAll("Hello everyone!")`, and a command goes out through the object from `getCmdChannel()`, as in `cmd->sendCommand(user, "custom-command-data")`.